A prompt cache read has no single price across Claude models. It falls into one of three tiers, each a share of the model's base input price. Claude Fable 5.2, Claude Mythos 5.2, Claude Fable 5.1, and Claude Mythos 5.1 are in the 2.5% tier. Claude Opus 5.6, Claude Opus 5.5, Claude Sonnet 5.6, and Claude Sonnet 5.5 are in the 5% tier. Every other model is in the 10% tier.